Priya maintains an MCP server for a bike-share company. When a planner asks Claude which stations run empty at rush hour, the answer comes back as a long text list of station names, and the planner then opens a separate mapping tool to see where they are. Priya wants the planner to get something clickable in the chat itself.

An MCP App fits this need. An MCP App is interactive UI, such as an interactive chart or map, that an MCP server renders inside a Claude conversation. Priya doesn't start a separate product for it. She builds the map with the MCP Apps SDK as part of the MCP server that she already runs, and her server then renders it in the conversation where the planner asked the question.